Instant Website by WeInc is a plugin listed in the Claude marketplace on claude.com. It takes a sentence about a business and turns it into a real website on the internet. WeInc's listing stresses that the result is a live link that anyone can visit, and that it is neither a mock-up nor a code file. The user works with the plugin by talking to Claude in the chat.